**Why did Claude Code start a background script for my /loop?**

*I ran `/loop` with a prompt and no interval, and Claude used something called Monitor instead of repeating my prompt. Did I do something wrong?*

Nothing went wrong. Omitting the interval asks for a dynamic schedule, and in a session where the Monitor tool is available, Claude may use Monitor directly for that request.

Monitor runs a script in the background and streams each line of its output back. This avoids polling altogether, and it is often more token-efficient and more responsive than re-running a prompt on an interval.

Two conditions are worth remembering. Monitor has to be available in the session, and using it is something Claude may do for a dynamic `/loop`, so it won't necessarily happen every time.